A developer at a podcast-transcription service writes a daily status line that says "nobody at Anthropic looked at our data yesterday" whenever his query comes back empty. That wording claims more than the query shows.

His query reads the Claude Platform Compliance API Activity Feed for `anthropic_access` events, which Access Transparency creates when someone at Anthropic views an organization's data. An empty result has two limits.

The first is scope. No events means that the feed shows no access by Anthropic personnel for everything Access Transparency covers, and it does not cover every piece of data in an organization.

The second is timing. An event can arrive up to 2 business days after the access it records, so yesterday's picture may be incomplete. He should report on a day once those 2 business days have passed and limit the statement to covered data.